**Three tool groups in the Vanta connector plugin, compared**

The Vanta connector, a Claude marketplace plugin for working with a trust management program in Vanta, lists its tools by name. Three groups of those names are set side by side here.

| Group | Listed tools include |
|---|---|
| Policies, controls, tests, evidence and documents | `createPolicies`, `checkRemainingPolicyDrafts`, `createControls`, `createPolicyControlMappings`, `assignTestOwnership`, `addDocumentsToEvidenceRequest`, `createCustomDocuments` |
| Privacy and data | `createControllerProcessingActivity`, `createDataController`, `createDataInventoryCustomFields`, `createDataSubjectRequest`, `createPrivacyAssessment`, `createPrivacyAssessmentVersion`, `createProcessorCategoryOfProcessing` |
| Risk and third parties | `createRiskScenarios`, `createTPRMVendorCustomFields`, `createThirdPartyTicket` |

The groups differ in size. Seven names are shown in each of the first two rows, while the risk and third-party row holds three.

They also differ in their opening verbs. Every privacy and data name above starts with `create`, and so does each of the three risk and third-party names. The policies and controls row is more mixed: four of its names start with `create`, and the remaining three start with `check` (`checkRemainingPolicyDrafts`), `assign` (`assignTestOwnership`) and `add` (`addDocumentsToEvidenceRequest`).

Some wording crosses from one group to another. "CustomFields" ends both `createDataInventoryCustomFields` in the privacy and data row and `createTPRMVendorCustomFields` in the risk and third-party row. Within the first row, "Documents" occurs twice, in `addDocumentsToEvidenceRequest` and `createCustomDocuments`, and `createPolicyControlMappings` joins policies and controls in a single name.

Whether any of these tools is available in practice depends on the connected organization's enabled features and on the user's permissions.